ESM and TranscriptFormer are biological foundation models available through the ToolUniverse integration for Claude. ESM provides protein language models, and TranscriptFormer provides single-cell foundation models. The integration is a desktop extension in the Claude Desktop App, and ToolUniverse bears no responsibility for the accuracy, completeness, or continued availability of the third-party resources it connects.